Before next quarter's campaigns begin, Kenji, a marketing analyst at an outdoor gear brand, must write up how their effect will be measured. His team uses Amazon Marketing Cloud (AMC), and he has a set of aggregate outputs that he is authorized to use.

The skill that matches his task is `amazon-ads-amc-measurement`, part of Amazon Ads Optimizer – Automations.app, a plugin of 12 Amazon Ads skills in the Claude marketplace on claude.com. The listing states that it designs privacy-safe Amazon Marketing Cloud measurement briefs from authorized aggregate outputs and known datasets. The result is a brief, and its inputs carry conditions: the outputs are aggregate and authorized, and the datasets are known ones. Kenji adds the plugin through "Add to Claude" and has the brief designed from those materials.